An engineer reviewing an agent's logs notices that before producing a Word file it reads a long reference document from top to bottom. He asks whether it could skim just the first hundred lines instead.

Under the docx skill in Anthropic's claude-agent-sdk-demos repository, it may not. The skill marks this step "MANDATORY - READ ENTIRE FILE" and adds: "NEVER set any range limits when reading this file." Which file depends on the job. Before creating a new document, Claude must read `docx-js.md`, about 500 lines covering detailed syntax, critical formatting rules and best practices. Before editing an existing document, it must read `ooxml.md`, about 600 lines covering the API of the Document library (the skill's Python library for editing Word's OOXML) and XML patterns for editing document files directly. Each is read from start to finish.